A newsroom's publishing agent asks an editor to confirm a command that deploys the site, and another script later issues a command that clears the build folder. The clearing ran first, while the editor was at lunch.

This follows from how Claude Managed Agents with async tools (beta, header `managed-agents-2026-04-01`) orders shell work in a cloud environment. A thread has one shell, shared by every script the agent starts on that thread. The server can make a `bash` call wait for the thread's running `bash` call to finish, whichever script issued it. A call awaiting your confirmation isn't occupying the shell, though, so calls made after it can go ahead of it.

A pending confirmation therefore doesn't act as a gate for other scripts. The cleanup should be issued only after the deploy call has returned.